Go tools including `kubectl`, `terraform`, `gcloud` and `gh` depend on `com.apple.trustd.agent` to verify TLS certificates in one Anthropic Sandbox Runtime (srt) setup on macOS: `httpProxyPort` combined with a man-in-the-middle (MITM) proxy and a custom certificate authority (CA). Granting access to that service from the sandbox has a price, since the README warns that trustd then becomes a potential route for data exfiltration. The boolean that grants it is `enableWeakerNetworkIsolation`, and it is false unless set.